**I see a 300-second timeout on scan-plugins. That's the cap for reviewing a whole plugin, correct? And which model does the review?**

Not quite. The `scan-timeout-secs` input of the scan-plugins action in anthropics/claude-plugins-community defaults to `300`, but it is the timeout for each request, not for each plugin. A large plugin takes several requests, because one with more than 1.5 MB of text is sent in parts, so the limit applies to each of those requests separately. As for the reviewer, the `model` input sets the model that reviews each plugin, and its default is `claude-opus-4-8`.